A session in Claude Code is one run of the `claude` command in a directory, lasting from launch to exit. Every session keeps its own conversation history. Project memory, which lives in `CLAUDE.md` files, is different: it carries over from one session to the next. Two built-in commands mark the boundaries. `/exit` (alias `/quit`) quits the CLI, and `/resume` (alias `/continue`) reopens an earlier session so the work can continue where it stopped.